Removing Claude Code's API request time limit does not let every call run forever: in a local session, a non-streaming attempt is still cut off at 300 seconds. The limit is removed by giving `API_TIMEOUT_MS` the value `0`, which works from Claude Code v2.1.305 onward. Choosing a positive number of milliseconds for `API_TIMEOUT_MS` instead makes that number the deadline by which each non-streaming attempt has to complete.

```bash
export API_TIMEOUT_MS="0"
claude
```